Each time a brand manager starts a new concept, she re-explains her team's guidelines from scratch. Joe Stych, Head of Product Marketing at Zapier, described a setup that avoids this. He connected Claude Cowork to Zapier's homepage, a custom skill holding the team's product marketing (PMM) guidelines, and internal tools through MCP, so that it could pull from Slack threads and Glean searches. He gives Claude new positioning, and it generates an HTML mockup. "After 15 minutes I'm sharing it with our team to build on," he said. Anthropic's guide "Deploying Claude across your organization" calls the skill "a Level 2 asset doing Level 4 work": one custom skill became how a whole function works, because the PMM context travels with it and any teammate can use it.